Every weekday Owen rides a train for forty minutes to campus, and he wants to spend that time memorizing the elements of torts instead of rereading his casebook. His paper cards have become an unsorted pile mixing three courses. The flashcards skill in the Law Student Plugin, part of Anthropic's claude-for-legal repository, handles both making cards and practicing them:

```
/law-student:flashcards [subject]
```

The skill generates flashcards or drills them. It organizes the cards in Leitner-style buckets and keeps them as per-subject markdown, so Owen's Torts cards stay apart from his Civil Procedure cards. It also has a session mode, written `--session <n>`, where `<n>` stands for a number that he supplies. To begin, Owen puts Torts in place of `[subject]` and has the skill generate cards, then comes back to the same skill to drill them.